# Design note: why the advisor tool has no input

In Claude Managed Agents (beta header `managed-agents-2026-04-01`), an agent's roster can name an advisor, a more capable model that the agent's working model consults mid-turn. At runtime the platform presents that entry to the working model's primary thread as a tool called `advisor`. The tool accepts no input.

The reason lies in what the advisor reads. The working model does not compose a question for it. When the call happens, the platform places the whole conversation up to that point before the advisor model. The guidance returns to the working model at the spot where the call was made, and sampling carries on from there.

With no query to shape, what remains for the developer to control is timing: at which moments the model reaches for the tool. That policy is set in the agent's system prompt. A prompt for an API-design agent can read:

```python
SYSTEM = """You are a backend engineer designing HTTP APIs.
You have an advisor: a more capable model that can review your conversation so far and
send back guidance. Consult it with the advisor tool before you commit to any decision
that would be expensive to reverse once clients depend on it: identifier and idempotency
schemes, pagination contracts, error semantics, versioning. Do routine drafting yourself.
When you consult, act on the guidance you get back and say what you changed."""
```

This prompt does three jobs. It names the trigger, which is a decision that is expensive to reverse. It excludes routine drafting from escalation. It also asks the agent to apply the advice and report its changes. An idempotency scheme for a refunds endpoint matches the trigger, since it is cheap to write and expensive to change after clients ship against it.